Where does the address go? A community radio station's volunteer coder has a link to an MCP server, a remote host for the station's playlist tools. His first attempt was to paste the link into the prompt of his Go assistant.

It belongs in a request field. The MCP connector, a beta feature of the Claude API, declares each server with a URL and a name. In the Anthropic Go SDK that looks like this, inside `anthropic.BetaMessageNewParams`:

```go
MCPServers: []anthropic.BetaRequestMCPServerURLDefinitionParam{
    {URL: "https://mcp.example.com/mcp", Name: "my-server"},
},
```

`URL` locates the server, and `Name` is what the rest of the request refers to. The declaration is not sufficient alone: `Tools` must also contain a `BetaMCPToolsetParam` with `MCPServerName: "my-server"`. He sends it through `client.Beta.Messages.New` with `anthropic.AnthropicBetaMCPClient2025_11_20` in `Betas`.